The minor segment is the optional last part of a dateless Claude model ID, the format used from the Claude 4.6 generation onward:

```text
claude-{name}-{major}[-{minor}]
```

It appears when a release has a minor version, giving IDs such as `claude-sonnet-4-6`, `claude-opus-4-6`, `claude-opus-4-7` and `claude-opus-4-8`. Major-version releases drop it entirely. That is why the ID for Claude Opus 5 is `claude-opus-5` and the ID for Claude Sonnet 5 is `claude-sonnet-5`.